"Adaptive (always on)" is the thinking entry for Claude Mythos 5, Claude Fable 5.2, Claude Opus 5.6 and Claude Sonnet 5.6 in Anthropic's model comparison. Adaptive thinking means the model decides how much to think, steered by effort. Claude Haiku 5.5 also has adaptive thinking, but its entry reads simply "Adaptive", with no "always on" label attached.